Availability of the bash tool extends to all Claude models through the Messages API. The tool, which lets Claude request shell commands for an application to execute, is offered on these platforms:

- Claude API
- Amazon Bedrock
- Amazon Bedrock (bedrock-runtime)
- Claude Platform on AWS
- Claude Models on Google Cloud (Anthropic managed)
- Claude Models on Google Cloud (Google managed)
- Microsoft Foundry

Its status is stable on each of the seven.